Twelve months after a study is completed is the target, not a fixed requirement, for its primary manuscript. Beyond that paper, findings reach scientific meetings as oral or poster presentations, and exploratory and subgroup analyses are written up in secondary manuscripts. Claude writes this plan into preliminary trial protocols as the publication timeline of Anthropic's clinical-trial-protocol skill, found in the anthropics/healthcare GitHub repository.